**`setupKeepAlive` pings in the Zoom plugin's RTMS bot example**

`setupKeepAlive(ws)` manages WebSocket keep-alive in the RTMS (Real-Time Media Streams) bot example of the Zoom plugin in anthropics/knowledge-work-plugins. Every `config.keepalive_interval_ms` it calls `ws.ping()`, provided the socket's `readyState` equals `WebSocket.OPEN`. Each `pong` event, the reply to a ping, updates the variable `lastPongReceived`.

```javascript
keepAliveInterval = setInterval(() => {
    if (ws.readyState === WebSocket.OPEN) {
        ws.ping();
        console.log('[KEEPALIVE] Ping sent');
    }
}, config.keepalive_interval_ms);
```